Unbilled does not mean free when thinking blocks are discarded on the Claude API: the lost reasoning may be regenerated, raising the session's total cost. Discarding is the opt-in alternative to the default outcome, in which a request whose `system`, `tools` or earlier messages were invalidly edited is refused wherever the preserved-thinking check is enforced. Both the opt-in and the report of which blocks were removed require a beta header, given along with the field on the Preserved thinking documentation page.